The NetSuite SuiteSkills plugin in the Claude marketplace shows five skills under its "What's included" heading. They are `netsuite-suiteskills-customers-sales`, `netsuite-suiteskills-finance`, `netsuite-suiteskills-onboarding`, `netsuite-suiteskills-operations` and `netsuite-suiteskills-workforce`. Four of them correspond to a business area (Customers & Sales, Finance and Accounting, Inventory and Operations, and Workforce), while the onboarding skill handles orientation for users who are getting started.